**How to stop a Claude Managed Agents session mid-run (TypeScript SDK)**

A Managed Agents session has an event stream that the client reads and an events endpoint that the client writes to. Stopping the agent uses the same write path as any other client input. You send an event whose type is `user.interrupt` through the beta namespace of the SDK.

```ts
const stream = await client.beta.sessions.events.stream(session.id)

await client.beta.sessions.events.send(session.id, {
  events: [{ type: 'user.interrupt' }],
})

for await (const event of stream) {
  if (event.type === 'session.status_terminated') break
  if (
    event.type === 'session.status_idle' &&
    event.stop_reason.type !== 'requires_action'
  ) break
}
```

**Step 1: send the interrupt.** The payload is an ordinary `events` array with one entry, and that entry needs only its `type`.

**Step 2: expect a delay.** The halt is not immediate. The session carries on until it arrives at a safe boundary, and only then does it become idle. A resolved `send()` call therefore does not tell you that the agent has stopped working.

**Step 3: drain the stream.** Keep reading events until one of two exits appears. The first is `session.status_terminated`. The second is `session.status_idle` with a `stop_reason.type` other than `requires_action`. An idle event that does carry `requires_action` means the agent is waiting on something from the client, so the loop stays open.

**Step 4: check the outcome.** Once the loop has exited, `sessions.retrieve()` lets you verify the state the session ended up in.

Other SDK languages follow the same shape: send, drain, then verify.